An operations lead at a publishing house wants a morning summary of the integrations that colleagues have asked for, and a way to pull up one entry when somebody follows up. Her developer is writing the job in Go.

Two beta methods of the Anthropic Go SDK read connector requests. `client.Beta.Organization.ConnectorRequests.List` sends GET /v1/organizations/connector_requests and returns `*pagination.PageCursor[anthropic.BetaConnectorRequest]`, a cursor-paginated page that feeds the summary. `ConnectorRequests.Get` takes a `directoryConnectorID`, sends GET /v1/organizations/connector_requests/{directory_connector_id} and returns one `*anthropic.BetaConnectorRequest` for the follow-up.

```go
var listParams anthropic.BetaOrganizationConnectorRequestListParams
page, err := client.Beta.Organization.ConnectorRequests.List(ctx, listParams)

var getParams anthropic.BetaOrganizationConnectorRequestGetParams
req, err := client.Beta.Organization.ConnectorRequests.Get(ctx, directoryConnectorID, getParams)
```

Here `ctx` is the `context.Context` that both methods take first.